A modelled volume of 1.687 in3 against a hand-calculated 1.688 in3, and a bounding box of 2.000 x 1.250 x 0.750 in that matches the drawing: these two comparisons test the generated CAD model in the sample data of Anthropic's claude-for-manufacturing geometry estimate contract. The hand figure takes a 1.875 block, less 0.147 for the bore and 0.040 for four corner fillets. Both comparisons live in `model_checks`, which sits in the `model` object beside `origin`, `document_ref`, `base_model_ref`, `cad_backend`, `generated_at` and `document_integrity`.